**Counting history shrinks per agent session**

*I thought Managed Agents condensed history silently, so I've been guessing from token counts. Is there a real signal I can tally?*

There is, and you can stop guessing. Claude Managed Agents emits an `agent.thread_context_compacted` event each time it compacts a session's conversation history. Compaction here means summarizing older context so that the history fits the context window. Because every compaction produces the event, the number of `agent.thread_context_compacted` events tells you how many times the session was condensed.

No opt-in is needed for the compaction itself. In Managed Agents it is always on (in beta), unlike the Messages API, where you enable it with a `compact_20260112` edit.